Elena administers a Claude organization that is on zero data retention. She is scripting changes to where safety-related data for a project area is kept, and she wants to know what each option switches on or off before running anything.

The field is `safeguards_storage`, inside a Workspace's `inference_data_privacy` in the Claude API's beta organization API, and it requires `efs-2026-10-01` in the `anthropic-beta` header. It governs the data that Anthropic's safeguards systems retain.

For organizations with zero data retention, `none` turns retention off and detaches this field's External Storage, while changing to `external` turns retention on. A change to `internal` must be made in the Console, so Elena leaves it out of the script. An Admin API key can set only `none`, and only when that doesn't detach storage; her other changes need an OAuth token or a user's or service account's API key.